A company that manages its chat plan at claude.ai can tell which product it has by looking at how it was bought. If Anthropic bills it, the plan belongs to a direct Anthropic account, which also covers the first-party Claude API and is managed in the Claude Console as well as at claude.ai. If the plan came through AWS Marketplace, it is Claude Enterprise procured through AWS Marketplace, a chat product with no API platform role, whose account and migration behavior are not those of Claude Platform on AWS.